**Porting a cURL InvokeModel call to the Rust SDK: where the version moves**

A request to Claude on Bedrock (`bedrock-runtime`) that was first written in cURL states its API version as the `"anthropic_version"` key of the JSON payload. When the same call is rewritten with the Anthropic Rust SDK, the version is configured on the client as the `anthropic-version` default header:

```rust
let client = bedrock::ClientBuilder::from_env()
    .region("us-west-2")
    .default_header("anthropic-version", "bedrock-2023-05-31")
    .build()?;
```

Claude models numbered 4.6 or lower need that header in Rust. The value is identical in both places: `bedrock-2023-05-31`.